**Getting events flowing again after an outage**

Camille repaired her agent's callback endpoint after a long outage, but no new events came. The MCP server had suspended delivery (`deliveryStatus.active: false`). She wondered whether to delete the subscription and start over.

With webhooks in the Model Context Protocol Events Extension (SEP-3415, created 2026-10-05, status Final), a refresh is enough. Her client calls `events/subscribe` again with the same principal, `delivery.url`, `name` and `arguments`. A successful refresh sets `active: true`, and the server resumes retrying pending events. If the client never refreshes, the subscription expires at its TTL, the lifetime that the server granted.

A no-expiry subscription (requested with `ttlMs: null` and granted as `refreshBefore: null`) lacks that backstop. The server MAY drop it after sustained delivery failure, and SHOULD attempt to send a `terminated` envelope, the control message announcing the subscription's end, when it does.